A music teacher's booking site shows lessons in an embedded Zoom window, and the student who maintains it wants his own control row underneath: list who is present, mute sound, switch off someone's camera, leave, and finish the lesson.

In Component View, the embeddable and Promise-based mode of the Zoom Meeting SDK for Web, these are methods on the `client` object. The zoom-meeting-sdk-web skill in Anthropic's knowledge-work-plugins repository shows `client.getCurrentUser()` and `client.getParticipantsList()` returning values directly. The audio and video calls are awaited, and `muteAudio` and `muteVideo` take a `userId`. `client.leaveMeeting()` leaves, while `client.endMeeting()` is host only, so the finish button works just for the meeting's host.

```javascript
const currentUser = client.getCurrentUser();
const participants = client.getParticipantsList();

await client.mute(true);
await client.muteAudio(userId, true);
await client.muteVideo(userId, true);

client.leaveMeeting();
client.endMeeting(); // host only
```